Three callbacks let a Windows app attach its own code to a Zoom meeting's lifecycle in the template supplied by the Zoom plugin from Anthropic's knowledge-work-plugins repository: one for joining (`onJoined`), one for the end of the meeting (`onEnded`) and one for being in the meeting (`onInMeeting`). Each is a function pointer with no arguments and no return value, passed to the constructor of `MeetingServiceEventListener`. One status handler decides which callback to run:

```cpp
void MeetingServiceEventListener::onMeetingStatusChanged(
    MeetingStatus status, 
    int iResult) {
```